Getting advice on Claude Code automations does not require letting a tool change the project. One plugin in the claude.com marketplace examines a codebase and returns recommendations while leaving the user's files unmodified, a behavior that its listing calls read-only mode. The plugin that works this way is Claude Code Setup, which suggests MCP servers, skills, hooks, subagents and slash commands.